**Zite plugin for Claude: which tools read or analyze records without changing them?**

Four tools in the Zite plugin's list serve reading and analysis of records: `query_records`, `count_records`, `get_record` and `aggregate_records`. Their names indicate the split. `query_records` runs a query over records, `count_records` counts them, `get_record` fetches a single record, and `aggregate_records` produces aggregations over records. These match the plugin's description in the Claude marketplace, which says Zite helps users inspect, query and analyze their private workspace data, including records and aggregations. Tools that write records, such as `create_record`, form a separate group in the plugin.